**What is Anthropic giving Claude subscribers for the Fable 5.2 launch, and is it only for the new model?**

Subscribers on eligible paid Claude plans get extra Fable usage for a limited time, starting when Claude Fable 5.2 launches on November 9, 2026. There are two offers. Plans and seats that already include Fable models get one to three Fable limit resets, which give back usage spent on Fable models. Plans and seats that normally pay for Fable with usage credits get a week of Fable models included in the plan, plus one reset. Resets require paid billing in place before November 9, 2026 at 10:00 am PT. Neither offer is restricted to the new model. Both cover every Fable model: Fable 5.2, Fable 5.1, and Fable 5.